**Design note: the shape of inputs and outputs in Claude Cowork tasks**

Example tasks in Claude Cowork, Anthropic's product for delegating work to Claude, differ in how much goes in and how much comes out. Noticing the shape helps when you decide what to give Claude and what to expect back.

**One input, many files.** In the textbook adaptation task, Claude Opus 5.5 starts from a single source page and reads it in detail. It then returns a finished file for each audience that needs the material. A single textbook spread, in the example, yields a slide deck and reading handouts written at three levels.

**Many files, one list.** The visual asset audit runs the other way. Claude Opus 5.5 in Cowork can go through a large folder of image exports at high resolution, looking for off-brand colors, outdated logos, and missing legal copy. You direct Claude to two places, your assets folder and your brand guidelines. The output is a list of violations sorted into categories, with a confidence rating attached to each.

**One question, three parts.** When the task is an ad-hoc data question, the deliverable has three pieces. Claude returns the query, the chart, and an answer in plain English.

**Rough in, formatted out.** The campaign brief task changes the finish of the material. Rough notes are the input, and a formatted campaign brief is the output.